Following a coworker's notes, Samuel opens Organization settings in Claude and looks for a page called Grants. It isn't there. He edits a role and checks the Models tab, and no Grants section appears there either.

Grants are programs that Anthropic issues to an organization after it applies and is approved. The Grants page and the Grants section of a role's Models tab are available only on Claude Enterprise plans, and grants show up only once Anthropic has issued one to the organization. When these areas are missing on an Enterprise plan, either the organization has no grant yet or Samuel's role can't view it. He should contact an Owner of his organization or the company's Anthropic account team. If the company hasn't applied for anything, Anthropic's Verification Portal shows which programs are available and takes applications.